**Timeline: Rakuten's adoption of Claude, 2024 to 2026**

Anthropic's customer article "Working at the frontier: How Rakuten builds agents overnight with Claude Fable 5" follows Yusuke Kaji, General Manager of AI for Business at Rakuten, across nearly a dozen Claude model launches.

**September 2024.** Kaji began testing Claude models. He compared trying a new model to setting out on a "new quest," and he described his method this way: "The way a good leader prepares stretch goals for their people, we prepare stretch tasks for a new Claude."

**March 2025.** Rakuten started using Claude. From then on it applied Claude to three kinds of work: faster software development with Claude Code, agents across its business functions, and AI features for millions of customers. Kaji gave three reasons for the choice of Anthropic as a partner: enterprise focus, leadership, and product taste.

**The arrival of Claude Managed Agents.** Inside a week, Rakuten had agents deployed in product, sales, marketing, and finance. They were plugged into Slack, Microsoft Teams, and Rakuten's own task system. For Kaji this was the second stage of a progression in the work he could hand to an agent: he first used Claude Code to ship production software, then built custom Claude Managed Agents for teams across the company.

**July 20, 2026.** Anthropic published the article. In it, Kaji's assessment was that Claude Fable 5 marked a step change for long-running enterprise agents.